# MuuMuu Domain: A Domain Registration Service Connected to Claude

Muumuu Domain, written ムームードメイン in Japanese, is a domain registration service operated by GMO Pepabo, Inc. (GMOペパボ株式会社). GMO Pepabo lists a plugin for it, called MuuMuu Domain, in the Claude marketplace, where it carries an "Add to Claude" button and a description in both Japanese and English.

The plugin reaches the service through a remote MCP server, which is the link between Muumuu Domain and an outside AI application. According to GMO Pepabo, this connection lets users integrate securely with external AI applications and finish, inside an AI workflow, operations that were previously done in the service's management screen (管理画面).

Those operations fall into two broad kinds. The first is acquiring a new domain. In conversation with an AI, a user can search for domains that are available, compare their prices and begin a purchase. The conversation stops short of payment, which the user completes personally on the Muumuu Domain site.

The second kind is looking after domains that the user already holds. The plugin can list them along with their expiration dates and show the details of each one. It can also display a domain's nameservers and update them, and it can switch auto-renewal on or off.

A person who holds several domains with Muumuu Domain could therefore ask which ones they own and when each expires, change the auto-renewal setting on one of them, and then search for a new name in the same conversation. If that person decides to buy the new name, the payment step takes place on the Muumuu Domain site.